**Q: What numbers should I expect from a plain retrieval augmented generation (RAG) setup with Claude, before any tuning?**

One reference point is Level 1, "Basic RAG", in the Claude Cookbook RAG guide published July 2, 2024. It used an in-memory vector database, Voyage AI embeddings and the Claude documentation as its knowledge base. On a 100-question evaluation it scored:

- Average precision: 0.4283
- Average recall: 0.6592
- Average mean reciprocal rank (MRR): 0.7367
- Average F1: 0.5193
- End-to-end accuracy: 0.71

That recorded run used Claude 3 Haiku to generate answers and Claude 3.5 Sonnet to judge them. Expect different absolute values if you re-run the notebook on current models, so measure your own baseline before comparing it with later improvements.